A token loaded with `ant auth print-credentials --env` (from `ant`, the Claude API CLI) lands in `ANTHROPIC_AUTH_TOKEN` and has two pitfalls. First, `ANTHROPIC_API_KEY` wins when both variables are set, so unset the key before the `eval`. Second, the token is short-lived and is not auto-refreshed inside an environment variable, so a long-running script must run `print-credentials` again before it expires.

```sh
unset ANTHROPIC_API_KEY
set -a; eval "$(ant auth print-credentials --env)"; set +a
```